During code review, an engineering manager called Hiroshi keeps finding payment calls that an AI agent wrote from memory and that no longer match the provider's current documentation. He wonders whether an agent can work from something fresher than what it learned in training.

For Mastercard's APIs, the Mastercard Developers plugin in the Claude marketplace addresses this problem. Its listing claims that agents "can discover services, retrieve integration guides, and generate accurate code without relying on stale training data." The basis it gives is live access: the server connects AI agents to Mastercard's full API catalog, so the information comes from Mastercard's developer platform.

The claim covers three activities that Hiroshi's team cares about: finding out which Mastercard services exist, fetching the integration guides, and writing code. The plugin is added through the "Add to Claude" link on its marketplace page.